**I'm new to Convex and my app will need logins, file uploads and a few tasks that run on a timer. I've heard the Convex plugin for Claude Code deals with that kind of work and not just schemas. Did I hear correctly?**

You did. According to its listing in the Claude plugin marketplace, the Convex plugin for Claude Code covers auth, file storage and scheduled jobs, which line up with your logins, uploads and timed tasks. Schema design is on the list too, along with backend development, real-time features and AI agents, for seven areas in total. That scope is the marketplace listing's own description of the official plugin, which Convex makes.